**Since Mythos 5.1 and 5.2 handle async tools on bedrock-runtime, Mythos 5 does too, correct?**

It doesn't. Claude Mythos 5 is absent from the Amazon Bedrock (bedrock-runtime) list for async tools, the Messages API feature that keeps a conversation going while a slow tool call runs. Thirteen models are on that list:

- Fable: Claude Fable 5.2, Claude Fable 5.1, Claude Fable 5
- Mythos: Claude Mythos 5.2, Claude Mythos 5.1
- Opus: Claude Opus 5.6, Claude Opus 5.5, Claude Opus 5, Claude Opus 4.8
- Sonnet: Claude Sonnet 5.6, Claude Sonnet 5.5, Claude Sonnet 5
- Haiku: Claude Haiku 5.5

Every one of them has the same limits on bedrock-runtime. Requests must go through InvokeModel rather than Converse, and the feature isn't available in AWS GovCloud.